An unwanted change to an artifact can be reversed with Undo when it was requested from within the artifact, because every such edit is stored as a new version. Anthropic's Claude changelog states it this way: "Each edit saves as a new version you can reverse with Undo." That versioning behavior belongs to the beta titled "Ask Claude from inside an artifact," announced on November 30, 2026.